**Which of my Outlook settings text goes out with each chat request?**

Every Claude for Outlook chat request includes the Instructions field and any text you wrote or allowed in the Writing style field. A style guide built from sent mail is included only for the user who agreed to build it or to use it. Some marked text in Instructions is left out. Add-in versions from April 13 to 17, 2026 wrote a short writing-style note there between two marker lines, and chat requests omit that note. While learning draft preferences is off, requests also omit the draft preferences summary if it is still on one line between its marker lines.